A bookkeeper who reviews supplier invoices in her browser has heard that the assistant beside her tabs has changed. She wants to know what she is actually using when she opens it now.

Anthropic's changelog entry "The Claude in Chrome side panel is now a Cowork session" answers her. Opening the Claude in Chrome side panel puts her in a Claude Cowork session, so opening the panel is the step she takes. According to Anthropic, this means that what she does there lands in her history, her skills and connectors come along into the browser, and a task begun in a tab can be finished later in the Claude desktop, web, or mobile app. At the announcement, the new panel was available on Ultra, Max, and Team plans and was rolling out to Pro.